Endpoints that begin with /v1/organizations/claude_tag/ include three resources: slack_channels, slack_workspaces and bundles. A Go developer looking for the matching SDK calls finds that each snake_case path segment corresponds to a service with a CamelCase name, `SlackChannels`, `SlackWorkspaces` and `Bundles`. In the Anthropic Go SDK these services are beta, and they share the parent namespace `client.Beta.Organization.ClaudeTag`.

```go
client.Beta.Organization.ClaudeTag.SlackChannels   // /v1/organizations/claude_tag/slack_channels
client.Beta.Organization.ClaudeTag.SlackWorkspaces // /v1/organizations/claude_tag/slack_workspaces
client.Beta.Organization.ClaudeTag.Bundles         // /v1/organizations/claude_tag/bundles
```